**`CLAUDE_CONFIG_DIR` in Bash or Zsh for a clean Claude Code session**

`CLAUDE_CONFIG_DIR`, placed in front of the `claude` command in Bash or Zsh, swaps `~/.claude` for another configuration directory and applies to that one launch only. With no Claude Code session running, create an empty directory, move into it, and start Claude Code:

```bash
mkdir -p ~/claude-clean/empty && cd ~/claude-clean/empty
CLAUDE_CONFIG_DIR=~/claude-clean/config claude --setting-sources user
```

The `--setting-sources user` flag turns off project configuration such as `.claude/settings.json`, `CLAUDE.md`, and `.mcp.json`. Managed settings still apply in this session.